**We onboard people every week and I'm tired of sending all the Claude invites myself. Can I hand that to our office coordinator?**

Yes. On a Claude Enterprise plan, create a custom role with the User Management admin permission set to "Can manage" and assign it to a group your coordinator is in. Their own role has to be set to "Custom."

Managing User Management lets them invite members, change member roles, remove members, and manage pending invitations. Those abilities come together, so you can't grant invitations alone. Admin permissions can't grant or revoke the built-in Owner, Admin, or Primary Owner roles, except that Owner access (beta) is treated differently.

If someone only needs to see who's in the organization, "Can view" gives read-only access to the Members page.